The clinical-trial-protocol skill in Anthropic's anthropics/healthcare repository makes protocol Section 6.2, Dose Modifications, conditional. Its target length is about 300 lines, and Claude is to generate it only when the intervention requires dose modifications, as with complex chemotherapy, immunotherapy or targeted therapy with known toxicities. For simple interventions, devices or fixed-dose drugs without modifications, the skill has Claude write this statement instead: "No dose modifications are planned for this study. If unacceptable toxicity occurs, study intervention will be discontinued per Section 7."